**Deciding when tool uses are cleared and how many remain**

Suppose clearing should start at 20 tool uses and leave 4 in the conversation. In the Claude API's beta Messages endpoint, the starting condition is a `trigger` counted in `tool_uses` or, alternatively, in `input_tokens` (minimum value 1). The retained number is a `keep` object typed `tool_uses`. Both belong to the `clear_tool_uses_20250919` context management edit.

```json
{
  "context_management": {
    "edits": [{
      "type": "clear_tool_uses_20250919",
      "trigger": {"type": "tool_uses", "value": 20},
      "keep": {"type": "tool_uses", "value": 4}
    }]
  }
}
```